A founder building a workshop-planning tool on Zoom has to choose between user-based sign-in and server credentials for reading boards. The Zoom plugin for Claude, a partner-built plugin in anthropics/knowledge-work-plugins, gives a clear order in its Whiteboard MCP reference. Use user OAuth first for Zoom Whiteboard MCP. Rely on Server-to-Server (S2S) OAuth only after confirming that the app can mint tokens and execute tools with the required Whiteboard scopes, the permissions a token carries.

The order follows the evidence. User OAuth with Whiteboard scopes was the verified working path for `list_whiteboards` and `get_a_whiteboard`. S2S can reach the gateway and complete discovery through `tools/list`, but read-tool execution must be validated separately for each app. The founder therefore starts with a user token that includes `whiteboard:read:list_whiteboards` and `whiteboard:read:whiteboard`, and tests S2S before depending on it.